**Our provider publishes its keys at a public URL but has no `.well-known` config document. Which `jwks` option do I pick for a Claude federation issuer?**

Choose `explicit_url`, which points Anthropic straight at your JWKS endpoint. The `jwks` field on a Workload Identity Federation (WIF) issuer, the record that registers an OIDC provider, takes one of three forms:

- `{"type": "explicit_url", "url": "..."}` names the JWKS endpoint directly, which fits your case.
- `{"type": "discovery"}` is for providers that serve `/.well-known/openid-configuration` at the issuer URL, so it won't suit yours.
- `{"type": "inline", "keys": [...]}` uploads the key set itself, for providers that the public internet can't reach.

In the Python SDK you pass the chosen object as `jwks` to `client.organization.federation.issuers.create`, authenticated with an `org:admin` OAuth token.